Inside a warehouse's workflow-automation tool sits a generic "send HTTP request" step. An operations analyst is using it to have Claude summarize the day's damaged-goods reports. He has pasted in the URL, the key and the JSON payload, but the step's body-type menu is still set to form data, left over from an earlier integration.

That setting has to change. A raw HTTP request to the Claude API must declare its body as JSON by sending the header `Content-Type: application/json`. It is a required header, together with `x-api-key` for authentication and `anthropic-version` for the API version. The cURL equivalent shows what the step should transmit:

```bash
curl https://api.anthropic.com/v1/messages \
  -H "Content-Type: application/json" \
  -H "x-api-key: $ANTHROPIC_API_KEY" \
  -H "anthropic-version: 2026-10-21" \
  -d '{
    "model": "claude-opus-5-6",
    "max_tokens": 16000,
    "messages": [{"role": "user", "content": "Summarize: pallet 12 crushed, 3 cartons wet in bay C"}]
  }'
```

He switches the step's body type to JSON and checks that the outgoing request shows `Content-Type: application/json`.